**To read RBAC groups in Claude Enterprise, it's the collection path for everything and the path plus an ID for one group, right?**

Yes. The Claude API's beta organization endpoints offer two GET requests for reading groups:

```
GET /v1/organizations/rbac_groups
GET /v1/organizations/rbac_groups/{rbac_group_id}
```

The first lists the RBAC Groups in the Claude Enterprise tenant. The second retrieves a single RBAC Group by ID, with that ID placed in the `{rbac_group_id}` segment of the path. A group's members are read through a separate request, `GET /v1/organizations/rbac_groups/{rbac_group_id}/members`, which extends the single-group path.